**Someone generated an "environment key" in the Claude Console. I can't find any activity type with that name. What should I filter on?**

Filter on `environment_token_minted`. The Compliance API calls this credential an environment access token, while the Claude Console calls it an environment key. The activity records that one was generated:

```
GET /v1/compliance/activities?activity_types[]=environment_token_minted
```

Each record carries `environment_id`, the tagged ID of the environment the token grants access to, and `token_id`, the tagged ID of the generated token. If the token was given a name when it was generated, that name is in `token_name`, which is optional and can be null. The record also includes an `actor` and an optional `created_at`.